To steer how deeply Claude Fable 5.1 reasons, set `effort`; when it is left unset on the Claude API, the value is `high`. A manual `budget_tokens` setting is the wrong tool here, because it belongs to extended thinking on earlier Claude models. Thinking stays on at all times on Claude Fable 5.1, with the model choosing the amount under the guidance of `effort`. This behavior is called adaptive thinking, and it is the model's sole thinking mode.